**The August 31, 2026 cutoff on Bedrock and Google Cloud**

Amazon Bedrock and Claude Models on Google Cloud (Google managed) tie the prefix check's default 400 error to account history for four models: Claude Fable 5.1, Claude Opus 5.5, Claude Sonnet 5.5, and Claude Haiku 5.5. The prefix check fails when content before a resent thinking block has changed. With `prefix_mismatch_behavior` unset, the error applies to AWS accounts or Google Cloud projects that first used any Claude model there on or after August 31, 2026. Earlier accounts and projects can get either a 400 error or no error.